**Suppose Claude Tag is turned on for my Slack channel because of a parent channel or the whole workspace. Does the Terraform data source tell me which parent or which workspace, or only the kind of level?**

It gives you an identifier as well. In the Anthropic Terraform provider's `anthropic_beta_claude_tag_slack_channel` data source, `sources.enabled` names the settings level that `enabled` (whether Claude is on) comes from. The `sources.enabled.slack_parent_channel` level carries `slack_channel_id`, the parent channel's identifier, which starts with `slch_`. The `sources.enabled.slack_workspace` level carries `slack_workspace_id`, the workspace's identifier, which starts with `slws_`. Both fields are read-only strings, and the `slws_` value differs from Slack's own workspace identifiers, which start with `T`.